**Q: How do I make an Anthropic federation rule accept exactly one Okta app and no others?**

A: Pin the app's Client ID. In the rule's `match` block, set `subject_prefix` to the complete Client ID that Okta generated for the service app, and leave off any trailing `*`:

```json
"match": {
  "subject_prefix": "0oa1b2c3d4e5f6g7h8i9",
  "audience": "https://api.anthropic.com"
}
```

This works because an Okta access token issued through `client_credentials` carries the app's Client ID in its `sub` claim, which is the claim the rule matches. The pin matters in Workload Identity Federation with Okta because all service apps on one authorization server share an issuer. Without `subject_prefix`, the rule would match all of them.